**A 400 response from Update Workspace Member**

When a POST to `/v1/organizations/workspaces/{workspace_id}/members/{user_id}` on the Claude API comes back with status 400, inspect `error.details.error_code` in the body. This path belongs to the beta Update Workspace Member endpoint, which may also return general HTTP errors, so the status alone does not identify the failure. The endpoint-specific code paired with status 400 is `workspace_member_limit_exceeded`.